**Did something change in early 2027 about what an API key is allowed to do in a Console org?**

Yes. On January 7, 2027, sensitive actions were blocked for API keys by default. From that date, an API key by default could no longer perform sensitive actions in a Claude Console organization, and inviting members was the example given of such an action.

Two details define the scope. The block was a default setting, and it concerned sensitive actions within a Claude Console organization. If you maintain automation written before that date which uses an API key for something like member invitations, this change is the first thing to check it against.